Ngozi is reviewing how trace export is configured for each of her organization's telemetry targets. She has been messaging colleagues one by one to ask what they set.

One request to the Claude API replaces those messages. In the example response of List Telemetry Destinations (`GET /v1/organizations/telemetry_destinations`), a destination includes a `traces` object with four fields:

```json
"traces": {
  "content_mode": "metadata_only",
  "enabled": true,
  "endpoint_url": "endpoint_url",
  "max_content_bytes": 0
}
```

These are `content_mode`, shown with the example value `"metadata_only"`, then `enabled`, `endpoint_url` and `max_content_bytes`. The destination also has a top-level `endpoint_url` field, so Ngozi's review sheet should label the one inside `traces` as `traces.endpoint_url` to keep the two apart.